**Weird split: my curl call acts as my `ant` login, but my SDK script in the same terminal acts as some other API key. How can both be true?**

An exported `ANTHROPIC_API_KEY` explains both results. The Anthropic CLI command `ant auth print-credentials --access-token` always reads the named or active profile, and a set API key doesn't override what it prints, so curl receives your profile's OAuth token. The SDK script reads environment variables instead. When `ANTHROPIC_API_KEY` and `ANTHROPIC_AUTH_TOKEN` are both set, the API key wins over the token.

Remove the key before loading the `--env` output:

```sh
unset ANTHROPIC_API_KEY
set -a; eval "$(ant auth print-credentials --env)"; set +a
python my_script.py
```

With the key gone, the script authenticates to the Claude API with `ANTHROPIC_AUTH_TOKEN`, the token that the `ant` profile supplied.